Every time Claude Code runs the test suite for Daniel's web service, the commands stop to ask whether they may reach the company's internal hosts. He wants the whole company domain approved in advance with a wildcard, except for the production host, which tests should never touch.

This is handled under `sandbox.network`, the Claude Code setting that controls which hosts, ports and sockets sandboxed commands reach. The sandbox isolates Bash commands on macOS, Linux and WSL2. Daniel adds the company wildcard to `sandbox.network.allowedDomains`, which pre-allows domains so sandboxed commands don't prompt for them. He then adds the production host to `sandbox.network.deniedDomains`, which blocks a domain even when it falls inside an allowed wildcard.

Both keys can go in any settings file: user (`~/.claude/settings.json`), project (`.claude/settings.json`), local (`.claude/settings.local.json`) or managed.